**"Keep commands focused" and "Test across installations"**

"Keep commands focused" and "Test across installations" are the seventh and eighth best practices for Claude Code plugin commands in the plugin-dev plugin's command-development reference (`plugin-features-reference.md`, anthropics/claude-plugins-official). A focused command has one clear purpose, delegates complex logic to scripts and uses agents for multi-step workflows. Testing across installations means verifying that paths work everywhere, testing with different arguments and validating error cases.